**Q: We build the beta header list per request from whichever tools are currently active. Any problem with that when tools are defined in messages?**

Yes: base the list on the conversation's history, not on the active set. Under the Claude API beta `inline-tools-2026-09-15`, a tool definition sent in a `role: "system"` message remains in the history even after a later `tool_addition` replaces the tool or a `tool_removal` withdraws it. Each later request still carries that definition.

If the tool has a dated `type` that needs a beta header, the header therefore has to go on every later request of that conversation, including those sent when the tool is no longer in use. Deleting the old definition message is no way around this, because it counts as a history edit for preserved thinking.